What the Claude Enterprise Analytics API returns varies with the Enterprise plan type:

- **All Enterprise plans:** engagement and adoption data is available.
- **Usage-based plans:** the cost and usage endpoints apply, giving per-user and organization-level token usage and cost over time.
- **Seat-based plans:** the cost and usage endpoints reflect usage credits only.